**Rebalancing bands in portfolio-rebalance-review**

The portfolio-rebalance-review skill in Anthropic's Claude for Financial Advisors plugin flags positions that exceed the rebalancing band. The default band is ±5% absolute, or the firm's stated band. The skill notes that illiquid sleeves, namely private equity, venture and real assets, typically carry a wider band than liquid ones. It treats a breach in such a sleeve as a commitment-pacing signal and not as a trade instruction, since the position can't be traded back. Claude is told to surface the breach as context rather than generate a change against it.